The error log of a PHP farm-equipment marketplace says only "Claude call failed", whether the network dropped or the request was rejected. Its developer wants the log to name the real cause.

In the Anthropic PHP SDK, both kinds of trouble, being unable to connect and receiving a 4xx or 5xx response, throw a subclass of `Anthropic\Core\Exceptions\APIException`. For a connection that failed or timed out, `getPrevious()` on `Anthropic\Core\Exceptions\APIConnectionException` returns the underlying exception. It returns `null` when there is none, so the result needs a null-safe read:

```php
use Anthropic\Core\Exceptions\APIConnectionException;
use Anthropic\Core\Exceptions\APIException;
use Anthropic\Messages\Model;

try {
    $message = $client->messages->create(
        maxTokens: 1024,
        messages: [['role' => 'user', 'content' => 'Describe this tractor listing']],
        model: Model::CLAUDE_OPUS_5_6,
    );
} catch (APIConnectionException $e) {
    error_log($e->getPrevious()?->getMessage() ?? 'No underlying exception');
} catch (APIException $e) {
    error_log($e->getMessage());
}
```